`permissions.additionalDirectories` is a Claude Code permission setting that gives Claude file access to directories outside the current one. Its scope is any settings file, so it may appear in the user file `~/.claude/settings.json`, the project file `.claude/settings.json`, the local file `.claude/settings.local.json`, or the managed settings deployed by an organization.